**Does the Ruby client renew a CLI sign-in?**

No renewal happens in the Anthropic Ruby SDK for `anthropic` gem versions up to and including at least 2.22.0. The sign-in in question is the profile produced by `ant auth login`, one of three credentials that a no-argument `Anthropic::Client.new` can pick up. The other two are the environment variables `ANTHROPIC_API_KEY` and `ANTHROPIC_AUTH_TOKEN`. A Ruby application running Claude Managed Agents on those gem versions can start from the CLI profile, but its client will never refresh that sign-in.